Inside a ferry-timetable chatbot's Java backend, a developer needs an unlisted key to sit within the request's metadata object, one level down from the top of the body. The builder for that object shows no method for the key.

For nested header, query parameter and body classes, the Anthropic Java SDK provides `putAdditionalProperty()` on the nested builder. The built nested object returns those entries through `_additionalProperties()`:

```java
Metadata metadata = Metadata.builder()
    .putAdditionalProperty("secretProperty", JsonValue.from("42"))
    .build();

MessageCreateParams params = MessageCreateParams.builder()
    .maxTokens(1024L)
    .addUserMessage("When does the morning ferry leave?")
    .model(Model.CLAUDE_OPUS_5_6)
    .metadata(metadata)
    .build();

System.out.println(metadata._additionalProperties());
```

`Metadata` comes from `com.anthropic.models.messages`, and `JsonValue`, which wraps the value as JSON, comes from `com.anthropic.core`. The key `secretProperty` is a placeholder. As with all `putAdditional` methods, the input must be trusted data, so a passenger's chat text should not be passed to it.